**Q: Docker Compose host, compromised MCP tunnel (Claude Enterprise), already ran `docker compose down -t 0`. Wipe steps?**

Store one evidence copy in encrypted offline storage first if your security team needs it. Then do two things.

Remove the daily renewal, since it can still run. Leave it only if you will reuse this deployment directory, which isn't an option when the tunnel's banner said "This is a beta tunnel."

Next, delete the stored credentials so that a new install doesn't use the old certificate authority again:

```bash
sudo rm -r /path/to/mcp-tunnel/data
```

Replace the path with this install's own directory, and write it out in full. The full path protects other directories that are also named `data`.